A developer who prefers the terminal to Claude Desktop can get Anthropic's coding agent working on a repository from the shell. Installation comes first:

```
curl -fsSL https://claude.ai/install.sh | bash
```

Next comes changing into the project directory and starting the agent, substituting the real directory for `<your-repo>`:

```
cd <your-repo>
claude
```

The final command, `claude`, is the one that opens Claude Code.